Kenji's team opens most of its pull requests as drafts and marks them ready days later. While tidying a new security workflow, he is tempted to shorten the list of triggers.

The sample pull request review workflow of the Claude Security plugin for Claude Code is saved as `.github/workflows/claude-security.yml` and includes these triggers and permissions:

```yaml
on:
  pull_request:
    types: [opened, synchronize, reopened, ready_for_review, edited]

permissions:
  actions: read
  contents: read
  pull-requests: write
```

The five types start a scan when a pull request opens, gets commits, leaves draft or changes its base branch. `ready_for_review` must be kept. Draft pull requests pass with no scan, so a draft has to be scanned at the moment it is marked ready. For Kenji's team, which drafts nearly everything, that trigger stays, along with the three permissions the workflow needs.